"Smart Embed CRM Integration" is the Zoom plugin's scenario for embedding the Zoom Contact Center softphone in a CRM, with screen-pop and contact lookup. The plugin is partner-built and kept in Anthropic's knowledge-work-plugins repository. The integration loads the Smart Embed iframe and handles its postMessage events: `zcc-init-config-request`, search, resize and engagement events. It then returns contact search results and routes the screen-pop in the CRM.